`agent.thread_message_received` is not part of how a dynamic workflow run finishes in Claude Managed Agents (beta). The run's end never produces this event, so code that blocks on it for a run is waiting for something that won't come. What follows `workflow_run.status_ended` is an ending notice, sent by the server straight to the agent. No stream shows the notice. The agent responds to it by taking a turn.